# Decision guide: which project endpoint in the Claude Enterprise Analytics API?

Claude Enterprise organizations can have two kinds of projects. A classic project bundles chats. A project in the new projects experience is one ongoing conversation in which Claude coordinates related work and opens a thread for each task. The Claude Enterprise Analytics API reports them separately.

| | Classic projects | New projects experience |
| --- | --- | --- |
| Endpoint | `/v1/organizations/analytics/apps/chat/projects` | `/v1/organizations/analytics/projects` |
| `project_id` prefix | `claude_proj_` | `chan_` |
| Volume field | `distinct_conversation_count` | `distinct_session_count` |

**You want all project usage.** Call both endpoints. A given project ID never appears on both.

**You hold a `chan_` ID.** Use `/v1/organizations/analytics/projects`. It accepts the same query parameters as the classic endpoint, and its `project_id` filter takes only `chan_` IDs.

**You want per-user activity for one project.** The project filter on user activity works for classic IDs alone, and a `chan_` ID gets a 400 error. Results for a user's day land in `chat_cowork_unified_metrics.chat` if that user sent a chat message that day in Chat and Cowork unified (Cowork's features inside claude.ai chat), and in `chat_metrics` otherwise.

**You want to separate live projects from archived ones in the new experience.** Read `project_status`, which is `active` or `archived`, or `null` when the project was deleted. Key rows on the ID, because `project_name` is `null` for private, deleted, and unnamed projects.

**You want to follow a project through an upgrade.** The API offers no field for this. An upgrade archives the classic project, leaves its chats there, and creates a new project with a separate `chan_` ID, so it can be listed on both endpoints under two IDs.

**Classic figures are declining.** Look at the new endpoint before concluding that usage fell, since new-experience usage is excluded from classic figures.